Rex the terrier got a reminder about hairball diets. The veterinary booking app behind it, written in Ruby, had Claude draft pet-care reminders in bulk and used a running counter to decide which reply belonged to which animal.

A counter assumes that replies come back in submission order, and Message Batch results can arrive in any order. The Claude Ruby SDK provides a label for this: each request passed to `client.messages.batches.create` carries a `custom_id`, and the matching result exposes it as `entry.custom_id`.

```ruby
batch = client.messages.batches.create(
  requests: [{
    custom_id: "request-1",
    params: {
      model: :"claude-opus-5-6",
      max_tokens: 16000,
      messages: [{ role: "user", content: "Draft a care reminder for a terrier" }]
    }
  }]
)

# after the batch has ended
results = {}
client.messages.batches.results_streaming(batch.id).each do |entry|
  results[entry.custom_id] = entry.result
end
```

The app records which pet `"request-1"` stands for at submission time and reads `results["request-1"]` afterwards.